**How do I find the server Deployment's name for self-hosted Claude Managed Agents on Kubernetes? I want it in a variable.**

Look it up by label in the `cma-server` namespace and store it in `$server`:

```bash
server=$(kubectl -n cma-server get deployment -l anthropic.com/role=server -o jsonpath='{.items[*].metadata.name}')
echo "$server"
```

The selector `anthropic.com/role=server` picks out the server's Deployment, and the `echo` shows what was captured. An empty result is your cue to check that `kubectl` points to the right cluster. Keep working in the same terminal afterward, since troubleshooting commands such as `kubectl -n cma-server logs job/$server-migrate`, which prints the database migration log, build on that variable.